Ingrid works at an agricultural cooperative that reaches Claude through Google Cloud, in the Anthropic managed setup. A harvest-planning agent built on Claude Managed Agents is done for the year, and she cannot see where her project and workspace fit into the request that retires it.

For the beta Archive Agent call on Google Cloud (Anthropic managed), both belong in the URL path. The host is `claude.googleapis.com`, followed by the project, `locations/global`, the workspace ID and `invoke`, and then `/v1/agents/$AGENT_ID/archive`:

```bash
curl https://claude.googleapis.com/v1/projects/$ANTHROPIC_GOOGLE_CLOUD_PROJECT/locations/global/workspaces/$ANTHROPIC_GOOGLE_CLOUD_WORKSPACE_ID/invoke/v1/agents/$AGENT_ID/archive \
    -X POST \
    -H 'Content-Length: 0' \
    -H 'anthropic-version: 2026-10-21' \
    -H 'anthropic-beta: managed-agents-2026-04-01' \
    -H "Authorization: Bearer $(gcloud auth application-default print-access-token)"
```

Because the workspace ID sits in the path, this example sends no `anthropic-workspace-id` header. Ingrid sets the three variables and sends the POST.